Restricting sideloading is the first step in setting up Microsoft sign-in for Claude for Microsoft 365, because a sideloaded manifest can request tokens from an Entra app that has the redirect URI `brk-multihub://pivot.claude.ai`. For Excel, PowerPoint, and Word, the admin deploys the add-in, turns off Office Store access, and then checks that members still see the add-in. For Outlook, the admin removes the My Custom Apps role. These settings limit sideloading, but may not block every way to do it.